A chart for a beekeeping advice service has a dip that worries its developer: the third of five spending settings shows less reasoning than the second, based on one request each. A dip like this also appeared in Anthropic's own test of effort, the setting for how many tokens Claude spends on a response. Over three runs on Claude Opus 5.5, `high` produced anywhere from 19 to 116 thinking tokens, with 450–578 output tokens, while `medium` stayed at 77–97 thinking tokens. One `high` run therefore thought less than every `medium` run. Since runs vary, a single request per level is too little to rank the levels. The developer should collect many real beekeeping questions, send each one through the Claude API at every level that the model has, and plot the average per level.